**Code review: a token provider for Idira SWA in Python**

The pull request connects a service to the Claude API with Workload Identity Federation. It adds a token provider, a function that fetches the service's JWT-SVID (the short-lived JWT that carries its SPIFFE ID) from the Idira Secure Workload Access (SWA) Agent:

```python
from spiffe import JwtSource  # pip install spiffe

jwt_source = JwtSource()


def fetch_jwt_svid() -> str:
    svid = jwt_source.fetch_svid(
        audience={"https://api.anthropic.com", "https://other.example.com"}
    )
    return svid.token
```

It also sets `subject_prefix` on the federation rule to `spiffe://prod.example.com/*` and removes the rule's `audience` field.

**Comment 1, the provider's shape.** This part is right. `JwtSource` from the `spiffe` package connects through `SPIFFE_ENDPOINT_SOCKET`, `fetch_svid` takes `audience` as a set of strings, and the function returns `svid.token`.

**Comment 2, the second audience.** Please remove it. When a JWT-SVID lists another service as an audience, that service could present the token to Anthropic. Ask for the Anthropic audience alone:

```python
svid = jwt_source.fetch_svid(audience={"https://api.anthropic.com"})
```

**Comment 3, the missing rule audience.** Omitting `audience` doesn't loosen the rule, which still checks for `https://api.anthropic.com`. The provider has to keep requesting that value.

**Comment 4, the wildcard.** No part of this service's ID changes, so `*` has no use here. Put the full SPIFFE ID in `subject_prefix`. Use the ID of the workload itself: a provider fetches the token as the workload, and that ID isn't necessarily the one that SWA gave spiffe-helper under a file-based setup.